Thousands of member records sit behind a community club's search tool, and the volunteer who maintains it wants callers to fetch them a slice at a time, with sensible values when nothing is specified. For MCP servers on v1 of `@modelcontextprotocol/sdk`, the Node/TypeScript guide in Anthropic's mcp-builder skill shows two pagination inputs in its sample search tool, both written with the Zod validation library:

```typescript
limit: z.number()
  .int()
  .min(1)
  .max(100)
  .default(20)
  .describe("Maximum results to return"),
offset: z.number()
  .int()
  .min(0)
  .default(0)
  .describe("Number of results to skip for pagination"),
```

`limit` is a whole number from 1 to 100 that defaults to 20, and it caps how many results come back. `offset` is a whole number of at least 0 that defaults to 0, and it says how many results to skip. The guide is in the anthropics/skills repository.